**Paging with `get_session_messages()`**

`get_session_messages()`, the Claude Agent SDK's Python function for reading a stored session's turns (v0.1.51 and later), accepts `limit` and `offset` so that a long session can be loaded one window at a time. Offsets run in chronological order, oldest first, which makes page 0 the beginning of the conversation. A chat view could load the last 50 messages when it opens and fetch older pages when the user scrolls up.

```python
from claude_agent_sdk import get_session_messages

# Page 0: the start of the conversation
start = get_session_messages(session_id, directory="/path/to/project", limit=50, offset=0)
```